**The Usage page and credit expiration dates**

The Usage page in Claude's Settings shows the expiration dates of usage credits, the funds that Pro, Max, and Ultra subscribers purchase to continue after reaching their plan's included limits. Anthropic also sends an email before purchased credits expire. These dates matter because credits bought on or after December 7, 2026 generally expire 12 months after purchase, with different dates in certain jurisdictions. Credits from before that date don't expire.